The Model Context Protocol (MCP) design principles number eight, and each one is phrased as a preference for one value over another:

1. Convergence over choice
2. Composability over specificity
3. Interoperability over optimization
4. Stability over velocity
5. Capability over compensation
6. Demonstration over deliberation
7. Pragmatism over purity
8. Standardization over innovation

All eight guide how MCP proposals are evaluated and how the protocol evolves. The numbering here is not a priority order, since conflicting principles are weighed against each other.